Minutes before a pub quiz, the question generator starts answering every request with a 400. The last commit came from a volunteer who typed a beta name from memory while giving `claude-fable-5-2` a backup model.

Server-side refusal fallbacks on the Claude API (beta; a policy-declined request is re-run on another model) accept exactly two beta values, and which one is allowed depends on the shape of `fallbacks`:

- Array form, such as `[{ model: "claude-opus-4-8" }]`: `server-side-fallback-2026-06-01` or `server-side-fallback-2026-07-01`.
- Scalar form, `fallbacks: "default"`: only `server-side-fallback-2026-07-01`.

Every other `server-side-fallback-*` string returns a 400. Since the `2026-07-01` value covers both shapes, the volunteer can use it in the TypeScript SDK call either way:

```typescript
const response = await client.beta.messages.create({
  model: "claude-fable-5-2",
  max_tokens: 16000,
  betas: ["server-side-fallback-2026-07-01"],
  fallbacks: "default",
  messages: [{ role: "user", content: "Write ten questions about famous poisonings." }],
});
```